**How an MCP server learns what the client supports**

To find out whether a client handles a feature such as elicitation, a Model Context Protocol (MCP) server on version `2026-07-28` looks at the request it has just received, because each request lists the client's supported features. What has been declared binds both sides for the whole interaction: client and server must each respect it. The location of the client's declaration is:

```
_meta.io.modelcontextprotocol/clientCapabilities
```